Put a large language model in a loop that runs in real time, let it engage with its surroundings and take actions, and point it at a clearly defined objective. Software built this way is called an AI agent. The term is central to understanding Claude Code, which works as such an agent; for instance, it runs your tests and uses the output to choose its next step.